An online bookshop's team revises its support assistant's instructions often, and a Java developer wants each run to state which revision it uses. In Claude Managed Agents, an update that changes an agent creates a new version, and a session can be given both the agent's ID and its version. The Java SDK (under `client.beta()`) does this with `BetaManagedAgentsAgentParams`:

```java
import com.anthropic.models.beta.sessions.BetaManagedAgentsAgentParams;
import com.anthropic.models.beta.sessions.SessionCreateParams;

var session = client.beta().sessions().create(SessionCreateParams.builder()
    .agent(BetaManagedAgentsAgentParams.builder()
        .id(agent.id())
        .version(agent.version())
        .build())
    .environmentId(environment.id())
    .build());
```

Check the import line. Despite its name, `BetaManagedAgentsAgentParams` is in `com.anthropic.models.beta.sessions`, not the `agents` package. The shorter form, `.agent(agent.id())`, passes the ID alone, so the typed builder is the one to use when the version should be included.